The `provider "anthropic"` block of Anthropic's beta Terraform provider signs in before planning starts, and its credential decides the workspace. One `terraform apply` therefore can't create a workspace and also manage Managed Agents resources in it. Use two configurations. The second runs with a credential for the new workspace and names that workspace in its provider block:

```hcl
variable "organization_id" { type = string }
variable "workspace_id" { type = string }

provider "anthropic" {
  organization_id = var.organization_id
  workspace_id    = var.workspace_id
}
```

With `workspace_id` set, the provider stops if the credential acts in any other workspace.